One pair of limits, 1M tokens of context and 128K tokens of output, covers every current Claude model with a version number starting at 5, with no exception for Haiku. Each of these models is Active on the Claude API, and ten carry no verification condition: three Fable, three Opus, three Sonnet and Claude Haiku 5.5. Three Mythos models, reserved for verified organizations, bring the 5-series total to 13.